Knowing that a workload runs on Amazon Bedrock is not enough to tell whether a pre-4.6-generation Claude model's ID contains a date, because the endpoint decides it. One endpoint lists such models with no date in the ID, the same practice as Microsoft Foundry and Claude Platform on AWS, and that endpoint is `bedrock-mantle`. Its model table shows the right ID. The endpoint with dated IDs, shaped as `anthropic.claude-{name}-{major}-{minor}-{YYYYMMDD}-v1:0`, is `bedrock-runtime`.